The `anthropic-workspace-id` header tells Claude Platform on AWS which workspace a request belongs to in the sample Update a Credential call, the beta endpoint (`anthropic-beta: managed-agents-2026-04-01`) that edits a vault credential. The Google Cloud (Anthropic managed) version of that call sends no such header and places `$ANTHROPIC_GOOGLE_CLOUD_WORKSPACE_ID` in the URL path after `/workspaces/`. On AWS, the curl option looks like this:

```bash
-H "anthropic-workspace-id: $ANTHROPIC_AWS_WORKSPACE_ID"
```